Among its guardrails, the customize skill of Anthropic's litigation-legal plugin (claude-for-legal repository) includes the rule "Never delete a section." When a user asks to "remove" a matter type from scope, Claude is instructed to offer to mark it with this label instead:

```
[Not currently handled]
```

Claude should also explain what changes in intake routing as a result.